**Q: I manage our SPIRE servers and I've been asked to hook them up to the Claude API. What access do I need on the Anthropic side before I start?**

You need permission in the Claude Console, for your Anthropic organization, to create three kinds of Workload Identity Federation (WIF) objects: service accounts, federation issuers and federation rules.

In a SPIFFE setup, the federation issuer is where you register your token issuer, for example the URL of your OIDC discovery endpoint. The federation rule matches the SPIFFE ID of the workload that calls the Claude API. Confirm that you have permission to create all three object types in the Claude Console before beginning, since it is a prerequisite alongside the SPIRE configuration work.